An engineering director at a ticketing company, Mei-Ling, finds paragraphs of numbers hard to follow during an outage. She wants to see at a glance when errors began to climb and whether the fix brought them down.

The claude-tag-oncall plugin for @Claude Tag in Slack tells Claude to show this with a chart. When a trend over time or a comparison across several things carries the point, Claude is to render it with the built-in `dataviz` skill. Examples are error rate across the incident window, pages per day across the rotation, and latency by region. Each chart must show something important and relevant to the investigation and is never decoration. The image is posted with a one-line caption giving window, source and takeaway, and incident timelines mark onset, change and mitigation. Where images can't render, a compact table takes the chart's place.